**Persistent memory in Claude Managed Agents**

Some agents need to carry information from one session to the next. Claude Managed Agents provides memory stores for this purpose. A memory store is persistent memory scoped to a workspace, and its contents remain after any individual session ends.

The model has two levels. The store is the container. Inside it are memories, and each memory is a single text document of at most 100KB. A memory lives at a `path` within its store and also carries an ID of the form `mem_...`.

A store comes into existence through `POST /v1/memory_stores`, the CreateMemoryStore operation, which accepts `name`, `description` and `metadata`. To see the stores that already exist, call `GET /v1/memory_stores` (ListMemoryStores). That listing understands `include_archived`, along with `created_at_gte` and `created_at_lte` for narrowing by creation time.

A session gains access to a store through its `resources[]` array. The entry looks like this, with the store's ID in place of the placeholder:

```json
{"type": "memory_store", "memory_store_id": "<your store ID>"}
```

Timing matters for this entry: a memory store can be attached only when the session is created. A session that started without the store cannot be given it afterwards, so the store has to exist first and its ID has to be in the create request.

Memory stores are in beta, and their endpoints use the `anthropic-beta: agent-memory-2026-07-22` header.